**`refresh_token_expires_in` and when it appears**

`refresh_token_expires_in` gives the seconds remaining before a `refresh_token` expires, in the token response for a Claude Platform OAuth (beta) `billing:attribution` connection. It is absent whenever the response has no `refresh_token`, and a `refresh_token` is returned only when the customer approved the `offline_access` scope. On a billing connection, an app can request `offline_access` only together with `billing:attribution`.